Triple Whale's Claude-powered agents are credited, in Anthropic's case study of the ecommerce company, with two results. The agents helped early customers see increases upwards of 50% in their north star KPIs (key performance indicators), and they reduced reporting time by over 70%. The case study attributes these results to early customers of Triple Whale's agents.